**Scaling every metered cost by one factor**

An administrator may want all costs counted against Claude apps gateway spend caps adjusted by the same factor, no matter which rate priced a request. The usage meter performs that multiplication after rate selection, so it covers overrides, list prices, and the unknown-model fallback alike. Left at its default of `1`, the factor changes nothing. The setting is `pricing.multiplier`, available when the gateway server runs Claude Code v2.1.227 or later.